Control over prompts or instructions can pass from a developer to the people who use the developer's product. One form: customers author a prompt, and Claude's response is passed through to them. Another form: customers write instructions for their own agents and receive whatever those agents produce. Claude Platform, which classifies an offering by what its end customers can do, lists both as promptable rather than non-promptable. The first form is a model gateway or resold API access, and the second is an agent or app builder.